**List API Keys and Update API Key (Claude API Organization endpoints)**

List API Keys and Update API Key are two operations among the Claude API's Organization endpoints. List API Keys uses the `GET` method on the collection path and lists API keys. Update API Key uses the `POST` method on the path of one key, named by `api_key_id`, and updates that key.

```
GET  /v1/organizations/api_keys
POST /v1/organizations/api_keys/{api_key_id}
```